**`tar` failed: rerun everything**

`tar` extracts the release archive among the commands that prepare a new release of self-hosted Claude Managed Agents on Docker Compose. After a `tar` error, the retry covers the whole set of preparation commands, in the same terminal that you were using. Correct whatever caused the error before you retry. Each run of those commands replaces the new `.env` and the new `compose.config.yaml`, so save any edits that you've made to either file beforehand.